**Code can’t run on this computer yet** is a notice that the Claude desktop app can show above the message box when Claude Science (beta) can't run code locally. Select **See how to fix**. The remedy depends on the cause: reinstalling the app, updating your operating system, or, on Windows, turning on **Virtual Machine Platform** in **Windows Features** and restarting the computer. Until the problem is fixed, code runs in the cloud, if your organization allows that.